# Worked example: pre-approve an in-process MCP server, but ask before deletes

This TypeScript Agent SDK script pre-approves every tool on an in-process MCP server named `records`, yet requires approval for `delete_record`. It needs Agent SDK v0.3.301 or later and Claude Code v2.1.301 or later.

```typescript
import { query, tool, createSdkMcpServer } from "@anthropic-ai/claude-agent-sdk";
import { z } from "zod";

const deleteRecord = tool(
  "delete_record",
  "Delete a customer record by ID",
  { id: z.string() },
  async ({ id }) => ({ content: [{ type: "text", text: `Deleted record ${id}` }] }),
  { annotations: { destructiveHint: true } }
);

const records = createSdkMcpServer({ name: "records", tools: [deleteRecord] });

for await (const message of query({
  prompt: "Delete customer record 42",
  options: {
    mcpServers: {
      records: {
        ...records,
        tools: [{ name: "delete_record", permission_policy: "always_ask" as const }]
      }
    },
    allowedTools: ["mcp__records__*"],
    canUseTool: async (toolName, input) => {
      console.log(`Approval requested for ${toolName}`);
      return { behavior: "allow", updatedInput: input };
    }
  }
})) {
  if (message.type === "result" && message.subtype === "success") {
    console.log(message.result);
  }
}
```

The object under `mcpServers.records` is an `McpSdkServerConfigWithInstance`. The spread supplies what `createSdkMcpServer()` returned (`type: "sdk"`, `name`, the `McpServer` `instance`, an optional `timeout`), and the `tools` list beside it holds `McpServerToolPolicy` entries. Two different things are called `tools` here: the option of `createSdkMcpServer()` takes tool definitions only, so the policy cannot go there.

Although the wildcard `"mcp__records__*"` covers the tool, `always_ask` sends the call to the permission callback `canUseTool`, and the script prints `Approval requested for mcp__records__delete_record`. In `auto` mode a classifier could approve the call first; the `destructiveHint: true` annotation keeps it going to the callback. The callback can still be skipped elsewhere: a plugin's mod can approve the call, `dontAsk` mode denies it unless a mod approved it, and `plan` or `bypassPermissions` mode can approve it earlier.

What the callback returns is a `PermissionResult`, which has either `behavior: "allow"`, as here, or `behavior: "deny"`.